**Q: How much slower does Claude get when the prompt is huge? I'm bracing for several extra seconds at 200K tokens.**

The measured penalty was much smaller than that. A Claude Cookbook latency test published November 2, 2026 timed one-token replies on the Claude API to new prompts with nothing cached, keeping the fastest of three runs:

| Model | 17,066 tokens | 100,002 tokens | 199,994 tokens |
|---|---|---|---|
| Opus 5.5 | 0.52s | 0.74s | 0.96s |
| Sonnet 5.5 | 0.44s | 0.74s | 0.94s |
| Haiku 5.5 | 0.50s | 0.76s | 1.02s |

Growing from about 17,000 to 200,000 tokens added about half a second on each of the three models, or roughly a quarter of a second per 100,000 input tokens. Taking the fastest run left out moments when the service was busy, and latency changes with service conditions, so your own timings may differ.